**The Mixpanel Connector for Claude: An Overview**

The Claude marketplace on claude.com carries a connector for Mixpanel, described in one line: "Analyze, query, and manage your Mixpanel data". Its purpose is to let people who keep data in Mixpanel work with that data directly in Claude. The marketplace page offers an "Add to Claude" button for it.

The work it supports falls into five areas. The first is analysis, where users can run three kinds: segmentation, funnel and retention. The second is exploring the event taxonomy, meaning the way a user's events are named and organized. Managing Lexicon metadata is the third area, and analyzing session replays is the fourth. The last is resolving data quality issues.

These capabilities are delivered through tools, the named operations that the connector makes available to Claude. There are 20 of them. Between them they deal with projects, events, properties, tags, issues, the Lexicon URL, queries, reports, dashboards and user replays data.

The listing also makes a claim about context. It says: "With Mixpanel as persistent context, Claude can reason about your product data alongside your code, documents, and decisions, across any conversation." In the listing's account, then, the connector does more than return query results. Product data from Mixpanel becomes one input that Claude can weigh together with a user's code, their documents and the decisions they are making, and this is not limited to a single conversation.